**Leaving the Google Cloud workspace ID out of PHP source**

A developer using Claude Models on Google Cloud (Anthropic managed) may wonder whether the workspace ID has to be passed in PHP, as it is here with a variable `$id`:

```php
$google = new Anthropic\GoogleCloud\Client(workspaceId: $id);
```

It does not, because the Anthropic PHP SDK also accepts the value from the environment. The variable to set is `ANTHROPIC_GOOGLE_CLOUD_WORKSPACE_ID`. Keep in mind that this client has beta status and needs the `google/auth` package, which is its soft dependency.